**Q: One-off export or recurring job? I want to keep the transcripts from Cowork scheduled task runs.**

Make it a recurring job. The user can delete a scheduled task at any moment, which deletes the sessions that its runs started, and the Compliance API cannot recover them afterward. Only what you exported before the deletion remains available to you. Waiting for a signal doesn't work either, because the Activity Feed records neither the task deletion nor the session deletions.

Pull the transcripts from the Compliance API's remote session endpoints, whose list returns cloud runs of Cowork scheduled tasks. These read-only endpoints are limited to Claude Enterprise organizations and need a Compliance Access Key with the `read:compliance_user_data` scope. An Admin API key (`sk-ant-admin01-...`) gets 403 Forbidden.